**Before I set `model.inference_geo` to `"us"` on a Claude Managed Agents agent, what does it do to the price?**

It raises token charges by 10 percent. Once an agent's `model.inference_geo` is pinned to `"us"`, the tokens consumed by sessions running that agent are billed at 1.1x the standard rates. This is the data residency multiplier, and it is the same one that applies to US-only inference on the Messages API.

Take Claude Opus 5.6, whose standard rates are $4 USD per million input tokens and $20 USD per million output tokens. At 1.1x, those become $4.40 and $22. A session with 50,000 input tokens and 15,000 output tokens would cost $0.55 in tokens instead of $0.50. These rates don't apply on Amazon Bedrock, where AWS bills sessions.